**Q: I assume Caffeine just generates a starting point and then I have to write code myself to change anything. Correct?**

No. Caffeine's listing in the Claude marketplace presents it as a no-code way to create custom software on demand. An app can be created in one message and then refined just by chatting, so later changes are made through conversation as well. The listing says this is meant "for you or your AI agent," meaning either a person or an AI agent acting for them can be the one creating the software. Claude and Caffeine handle building and shipping the resulting full-stack web app.